**A second `tunnel` key at the bottom of the file**

A music festival's platform team must start sending its Claude Enterprise connection through a new company gateway. A developer pastes a snippet at the end of the Helm values, and the file now has the same top-level key twice.

For an MCP tunnel in Claude Enterprise deployed with Helm, the forward proxy settings are merged into `values.yaml`, reusing any keys that already exist, such as `tunnel`. The setup component and the tunnel client each get `HTTPS_PROXY` through `extraEnv`:

```yaml
setup:
  extraEnv:
    - {name: HTTPS_PROXY, value: "http://proxy.example.corp:3128"}
tunnel:
  client:
    extraEnv:
      - {name: HTTPS_PROXY, value: "http://proxy.example.corp:3128"}
```

The developer moves the `client.extraEnv` entry under the original `tunnel` key and deletes the duplicate. The festival's stack is already running under Argo CD, so automated sync is turned off first and stays off until the result is verified. The address carries no credentials, since the pod spec and Helm history store it.